Two divisions of a car-rental group share one Claude-powered damage-report classifier. One calls the Claude API directly and the other runs it on Vertex. A developer planned to hand both the same test-cost estimate.

The token counts come from measurement, but the per-token prices must belong to the provider that the app runs on. In the Claude API skill's eval-building workflow, dollars per full eval run are tokens multiplied by that provider's prices. First-party Claude pricing applies to first-party use. An app on Bedrock, Vertex or another provider is costed from that provider's rate card.

So the developer prepares two estimates. Each starts from the `usage` recorded in a pilot, a small trial run of the eval. The direct division's estimate uses first-party prices, and the Vertex division supplies its rate card for the other.